Step 1 of `memo_task.md`, the weekly memo prompt of the Research Desk in Anthropic's anthropics/cwc-workshops repository, sets up EDGAR access before anything else. The Research Desk is a Claude Managed Agents workshop sample that reads SEC filings. The agent is told to run this command, in which `{edgar_identity}` is a template placeholder:

```
export EDGAR_IDENTITY="{edgar_identity}"
```

The same step directs the agent to use the `edgartools` package as documented in its edgartools skill.